Lucía is starting an internal coding assistant for her university lab with the Claude Agent SDK. She wants it to follow lab conventions, and teammates each suggest a different place to put the rules.

The SDK offers four customization methods: a CLAUDE.md file, an output style, `systemPrompt` with `append` on the `claude_code` preset, and a fully custom `systemPrompt`. The `claude_code` preset is the system prompt of the Claude Code CLI.

Three questions separate them. First, where does the text live? CLAUDE.md and output styles are files, while the two `systemPrompt` options sit in code. Second, how is it shared? CLAUDE.md is per project, output styles work across projects, and the code options are copied. Third, what survives from the preset? The first three keep its tool guidance and safety instructions; a custom prompt keeps neither unless Lucía writes them in.